Amara administers Claude Enterprise for a holding company with several subsidiaries, each a child organization linked to the parent. To inspect a subsidiary's plugin, she has been asking its local administrator to look it up and email the result.

The optional `organization_id` query parameter on Get Plugin, part of the Claude API's Plugins API, removes that step. It selects a child organization to read in place of the organization where the key was created. Reading a child this way requires a `read:org_audit` or `read:compliance_org_data` key created for all of the parent's linked organizations; `read:compliance_org_data` is accepted only while the Compliance API is enabled. The value is the child's UUID or its `org_`-prefixed ID.

```bash
curl "https://api.anthropic.com/v1/organizations/plugins/$PLUGIN_ID?organization_id=$ORG_ID" \
    -H 'anthropic-version: 2026-10-21' \
    -H "Authorization: Bearer $ANTHROPIC_API_KEY"
```